A technical lead is deciding how far her team can lean on a plugin's Zoom chat reference material. She wants to know when it was first released and which topics that release included.

The version history of the Zoom plugin's Team Chat skill, `build-zoom-team-chat-app`, records v1.0 on 2026-02-09 and calls it "Initial comprehensive documentation". That first release covered four areas: core concepts (API selection, environment setup and webhooks), a complete chatbot setup example, a message cards reference, and common-issues troubleshooting.

Those areas match what the skill's documentation status marks as complete, along with the main entry point. The same status list marks items such as the OAuth Setup Example, Send Message Example and LLM Integration Example as pending with high priority, so she should expect the v1.0 material to center on choosing an API and setting up a chatbot.